**`wait` combined with another tool call**

A `wait` call that shares a response with another tool call is never held by an async tool loop on the Claude Messages API. Holding means leaving the call unanswered until background work finishes, and that would delay the other tool's first result. The loop answers every call right away. Anthropic's Python example allows a hold only when all calls are waits:

```python
limit = 0
if all(call.name == "wait" for call in calls):
    limit = MAX_WAIT_SECONDS
```

Here `limit` is the longest hold in seconds, and it stays at 0 for a mixed response.